Over a year of estimates, the agent inside a construction-bidding tool has organized its notes by region, then supplier, then material. The developer wants a compact overview page and has been fetching every entry and throwing away the deeply nested ones in application code.

Claude Managed Agents keeps these notes in a memory store (public beta), a collection of path-addressed text files that persists across sessions. The Python SDK's list call has a `depth` parameter that bounds how far the hierarchical tree walk goes, so the limit is set on the request itself.

```python
for m in client.beta.memory_stores.memories.list(store.id, path_prefix="/", depth=1):
    print(m.type, m.path)
```

A hierarchical listing can include `memory_prefix` entries, directory-like nodes with only a `path`, alongside `memory` entries. `depth` and `path_prefix` work on the same call. The SDK supplies the `agent-memory-2026-07-22` beta header automatically.